**Can an Anthropic-defined server tool be introduced later in a chat?**

Yes, in the Claude Messages API beta enabled by `inline-tools-2026-09-15`. Mid-conversation definitions aren't limited to tools you write yourself: Anthropic-defined client and server tools work too, configured as they would be in `tools`, including `defer_loading` or `cache_control`. Computer use and browser use are the exceptions for now. Defining either in a message yields an explanatory 400 error, so they belong in `tools`, offered afterward through a reference. Every other supported entry goes in the `definition` field of a `tool_definition` object within a `tool_addition` block.